# Worked example: content mode and the content size limit

Suppose the `anthropic_beta_telemetry_destinations` data source of the Anthropic Terraform provider, a public beta, returns three telemetry destinations. A telemetry destination is an OTLP/HTTP endpoint that the API delivers spans to, spans being the records within a trace. The values below are illustrative.

| Destination | `traces.content_mode` | `traces.max_content_bytes` |
|---|---|---|
| A | "content" | 4096 |
| B | "content" | `null` |
| C | "metadata_only" | 4096 |

Two definitions are needed to read the table. `content_mode` states what the exported spans contain, and its only available values are "metadata_only" and "content". `max_content_bytes` caps the bytes of content in one exported span, where content means model prompts, model responses, tool inputs and tool outputs.

**Destination A** has a limit in force. When a span's content runs longer than 4096 bytes, the API shortens it to that size and then delivers the span.

**Destination B** sets no limit of its own. Because its `max_content_bytes` is `null`, the API's maximum is the only bound on how much content a span can carry.

**Destination C** shows the same number as A, but the number is not yet doing anything. A destination in `metadata_only` mode retains its `max_content_bytes` value, and that value applies once `content_mode` is `content`. If C later moves to "content", its 4096-byte limit takes effect.

A number in `max_content_bytes` therefore has to be read together with `content_mode`. Both attributes are read-only in this data source, which reports them without changing them.